Before a quarterly review, the sales director at a commercial cleaning firm has to explain why prospects walk away and what existing clients grumble about. Listening to every call himself would take too long. His team uses Quo, a business phone system, and its listing in the Claude marketplace says that Claude can search, analyze, and summarize conversations once Quo is connected. The listing gives three sample questions for the insights Claude can surface:

- "Why are we losing deals?"
- "What do customers love about our service?"
- "What complaints show up most often?"

The first and third match what the director needs. He can connect Quo, which gives Claude access to customer calls, text messages, and contacts, and put those questions to Claude directly.